`claude plugin test` is the shell command that runs the automated tests of a Claude Code mod, a plugin whose hooks module reacts to Claude Code events. It needs no Claude Code session, no sign-in, and no network. Run it from the mod's own directory, for example from `first-mod`:

```bash
claude plugin test
```